A working folder in Claude Cowork is the folder on your machine that Cowork reads from during a task. For a clickable prototype, drag in the flow description or spec, the component library export, your tokens and sample content, then point Cowork at the folder. An example folder, Prototypes / Invite-Flow, holds `invite-flow-spec.docx`, `tokens.json` and `design-system.css`. Cowork writes the prototype HTML back into a subfolder of it.